An AWS account that has zero data retention (ZDR) and uses Amazon Bedrock's `bedrock-mantle` endpoint needs the retention mode `none` on that endpoint, so that Bedrock blocks any model that would store requests or responses. Check your models' allowed modes and note the existing mode beforehand. Then open AWS's data retention guide (https://docs.aws.amazon.com/bedrock/latest/userguide/data-retention.html) and, specifying `none`, send the request found under "Set account-wide data retention in a specific Region".